Overnight, Dmitri leaves Claude Code working through a long database migration. The morning logs show a stretch in which the API was overloaded and the gaps between retries stopped growing at about half a minute. He would rather have the later attempts wait longer.

That plateau is the ceiling on Claude Code's backoff, the wait between retries of a request rejected with a `529` overloaded error. `CLAUDE_CODE_OVERLOADED_RETRY_MAX_DELAY_MS` sets the ceiling, which defaults to 32000 milliseconds. Raising it lets later retries keep spreading apart.

```json
{
  "env": {
    "CLAUDE_CODE_OVERLOADED_RETRY_MAX_DELAY_MS": "120000"
  }
}
```

The variable requires Claude Code v2.1.296 or later, and values above 64000, including Dmitri's 120000, require v2.1.323 or later. It takes whole milliseconds from 32000 to 300000 in plain digits; any other value is treated as unset.